An IT administrator at a mid-sized firm gets a ticket from a paralegal who wants to reach the firm's Thomson Reuters legal assistant from inside Claude and asks what she must have in place first. The CoCounsel Legal connector, listed in the Claude marketplace, has three prerequisites:

1. A CoCounsel Legal license.
2. A completed switch to the next generation of CoCounsel.
3. A Thomson Reuters Account.

All three are needed together. A license alone is not enough if the paralegal has not yet switched to the next generation of CoCounsel, and having switched does not remove the need for a Thomson Reuters Account. The administrator can check each item against the paralegal's situation before she selects "Add to Claude" on the connector's listing page.